**Q: In the claude-for-manufacturing plugin, what goes in the `exceptions` field of a pulse day record?**

The pulse day record is the row that the `morning-plant-pulse` skill writes for each site and production day, under a contract in Anthropic's claude-plugins-official repository. Its `exceptions` field is required and holds a list of objects, each with `ref`, `kind` and `commitment_impact`. The contract's sample data includes this entry:

```yaml
exceptions:
  - { ref: WO-88412, kind: late_job, commitment_impact: "Example Hydraulics PO ships 2 days late" }
```

Class 6 records never appear in the list, with one exception. If a class 6 record carries `contradicted_by` in the dataset, it can be listed, and its `kind` is then `one_sided_contradicted`. A day with nothing to list still has the field, written as `exceptions: []`.